# How to delete what Claude for Outlook has learned about your writing

Claude for Outlook, one of the Claude for M365 add-ins, keeps what it learns about your writing in a local store on your device named `claude-mail-style`. To clear it:

1. Open the add-in's settings and find "Writing style".
2. Select "Delete what Claude has learned about my writing".
3. Check whether the add-in reports that some data could not be deleted. That message appears when Office has not yet told the add-in which user is signed in and data exists under an earlier Office identity. The add-in cannot tell whether that data is yours, so it leaves it. Close the add-in, reopen it, and delete again.

## What changes on that device

- Your writing style guide, scratchpad, saved edits to drafts, and draft preferences are deleted from `claude-mail-style`.
- The Writing style field is emptied, including text you typed yourself.
- The Instructions field loses the draft preferences summary, unless its marker lines or opening words were edited or a line was added between them. The writing-style note that versions from April 13 to 17, 2026 added is removed too, with anything else between that note's marker lines.
- A read of sent mail that is under way is stopped, or is kept from saving anything.
- A new chat starts, because the open one holds scratchpad text. A chat in another pane stays open, and if it had read the scratchpad it can no longer save it.

## What remains

Memory notes are not deleted. Saved conversations also stay, and their earlier messages can hold scratchpad text and proposed writing style changes. Anything already sent to the model endpoint cannot be deleted by this action.